**AWS variables are set, but `ant` isn't using Bedrock**

A machine can have `AWS_REGION`, `AWS_PROFILE` or even `AWS_BEARER_TOKEN_BEDROCK` exported and still see the Claude Platform CLI, `ant`, ignore Amazon Bedrock. This is by design: those variables are set on AWS machines for other tools, and none of them alone switches the CLI to Bedrock. To select Bedrock, name a Bedrock region explicitly, either by passing `--bedrock-region` or by exporting `ANTHROPIC_BEDROCK_REGION`.

```sh
export ANTHROPIC_BEDROCK_REGION=us-east-1
```